Each kind of data already in a SIEM (security information and event management tool, for example Splunk, Datadog, Microsoft Sentinel, or Cribl) has a matching field on Compliance API activities. Network, VPN, and endpoint logs line up with `actor.ip_address`. Device and endpoint inventory, plus the requesting client app, correspond to `actor.user_agent`. An identity provider's stable user identifier pairs with `actor.user_id`, while directory email pairs with `actor.email_address` if no stable ID is available. To correlate any source by time window, use `created_at`.